**We have an orchestrator sitting in front of several specialist agents, and we want to simplify it. Has Anthropic published any starter code for that?**

Yes. The single agent loop kit, in Anthropic's GitHub repository anthropics/single-agent-loop-kit, is a starter kit for this kind of move. It begins from a multi-agent system, meaning a router or orchestrator in front of specialist subagents, and helps move it toward one agent loop that loads skills and tools on demand. The code is licensed under Apache-2.0. Note its status before depending on it: the README says "Reference implementation. Not maintained and not accepting contributions."